**Our gateway handles login itself. Do I still have to fill in OIDC settings in Claude Desktop?**

Not if it publishes its authorization server metadata at the expected path. In Claude Desktop on third-party (3P), leave `inferenceGatewayOidc` unset when the LLM gateway runs its own sign-in and serves this address under its base URL:

```
<baseUrl>/.well-known/oauth-authorization-server
```

The `inferenceGatewayOidc` object exists for a different setup, where an external identity provider signs the user in and the app passes that provider's token to the gateway as the Bearer credential. It is deprecated in favor of `inferenceIdpOidc` but keeps working, with no end date set.